**Why would an agent call tools before even reading my new message? It happened right after we unpaused on self-hosted Claude Managed Agents.**

The session probably had an unfinished turn. When a session's last model call failed or returned empty, the next message can make the server repeat that call. The agent can then call tools before it reads what you just sent, even if your message said to stop.

Messages aren't the only trigger. A tool result that arrives late, or is sent a second time, can also restart a failed model call.

Archiving the session prevents both cases, though you can't reverse it and `/workspace` can be lost. To keep the session, hold back your applications and your own workers until an administrator has ended those unfinished turns with `user.interrupt` events.